**Q: Our Enterprise Admin Console JSON has an ask rule for `Bash`, so Claude Code should prompt before every shell command. One developer says she isn't getting prompts. How is that possible?**

She may have set `sandbox.autoAllowBashIfSandboxed` to `true` in her own settings. With that value, a `permissions.ask` rule for `Bash` with no pattern, such as `Bash` or `Bash(*)`, stops asking for commands that run in the sandbox.

To keep the rule asking, set the key to `false` in the JSON on the console's **Claude Code** page:

```json
{
  "permissions": { "ask": ["Bash"] },
  "sandbox": { "autoAllowBashIfSandboxed": false }
}
```

Like the other sandbox settings in this JSON, it applies when the sandbox is on.